**Auto mode review order in Claude Desktop on 3P**

Auto mode is the mode in which a safety classifier reviews Claude's actions and blocks the ones it judges risky. In Claude Desktop on 3P, a session in this mode asks the organization's model provider for the review first. The exception is a gateway where server-side Auto mode checks are off. Whenever the provider doesn't review the session, Claude Code's built-in safety check does the reviewing. That built-in check ends for all organizations, and afterward Claude Desktop 19.9903.1 or later asks the provider even where server-side checks are off.